**Refining a briefing without re-querying everything**

Adjusting a daily briefing does not have to mean querying every connected tool again. Because your opening request already set up the context, later prompts can build on it, provided you keep them in the same conversation. This is the recommended way to iterate on a briefing in Cowork, Claude's workspace for messaging, task and dashboard sources.